Built-in retrying is active in the Anthropic C# SDK as soon as a client is created with `AnthropicClient client = new();`. It covers connection errors, timeouts, 5xx server errors and three specific statuses: 408 Request Timeout, 409 Conflict and 429 Too Many Requests. A Claude API request that fails in one of these ways is retried up to two times, which makes three attempts in total. When a response carries an `x-should-retry` header, the SDK follows that header instead of the status.